**Q: One of our roles shows `capability_access_all` in Terraform. That means it has absolutely everything, model access included?**

It does not. In the `anthropic_beta_rbac_role_permissions` data source of the Anthropic Terraform provider (`anthropics/anthropic`, public beta), `capability_access_all` is a blanket capability-access mode that appears as the `action` of an `organization` grant. It grants every product-feature entitlement, such as `chat`, with one exception: `inference_hooks_inspection`. A role holds that entitlement only through its own row, so a role has it only if a separate item in the `items` list grants it.

The mode also does not grant model-access entitlements. A role with `capability_access_all` gains no model access from that row.